Update Slack Workspace, the beta Claude API endpoint for a Slack workspace's stored Claude Tag settings, lists two error codes under HTTP 404 and one under HTTP 409. The 404 codes are `environment_not_found` and `slack_channel_set_up_environment_not_found`. The 409 code is `slack_channel_set_up_settings_conflict`. Each is delivered as the value of `error.details.error_code` in the body of the response to `POST /v1/organizations/claude_tag/slack_workspaces/{id}`.